A Go developer maintains the admin dashboard of a translation service. One customer gets zero data retention (ZDR) through the service, and he can't work out which field holds that customer's approval state.

On Claude Platform, ZDR for a platform's end customers uses the same eligibility mark as Enterprise Frontier Safeguards (EFS). Because the mark is shared, a ZDR customer's status is reported under the EFS name, in `programs.efs.status`. In the Go and C# SDKs, the field is `Programs.Efs.Status`, which is what his dashboard should read.

Sharing a mark doesn't make the two offerings interchangeable. ZDR has its own terms and its own workspace, so this customer's ZDR traffic goes through the workspace set up for ZDR. If the service's customers apply to Anthropic directly, a separate process lets end customers apply for zero data retention.